**Add a CA: the four steps on a Claude Enterprise MCP tunnel**

Adding a certificate authority (CA) makes it active on a Claude Enterprise MCP tunnel that uses your own certificates. The steps are:

1. Print the fingerprint of `ca.crt`.
2. Have an Owner add the certificate.
3. Compare the fingerprints.
4. Wait 1 minute, since a new CA can take time to apply.

Complete all four before deploying any certificate from that CA. Requests fail unless the CA is active on the tunnel.